**Reading the stop reason from a stream in the Anthropic Python SDK**

*Python, streaming from Claude. How do I find out why generation ended?*

Open the stream with `client.messages.stream`, loop over its events, and look for the one whose type is `message_delta`. The reason that Claude stopped generating is at `event.delta.stop_reason`. Check that the value is set before you act on it:

```python
import anthropic

client = anthropic.Anthropic()

with client.messages.stream(
    model="claude-opus-5-6",
    max_tokens=1024,
    messages=[{"role": "user", "content": "Hello!"}],
) as stream:
    for event in stream:
        if event.type == "message_delta":
            stop_reason = event.delta.stop_reason
            if stop_reason:
                print(f"Stream ended with: {stop_reason}")
```

The `message_start` event carries only `null` for this field, which is why the code filters on `message_delta`.